Rosalind's early-morning documentation cleanup keeps stopping to ask for approval while she is away from her desk, so she arrives to unfinished work.

For a local scheduled task in Claude Code Desktop (Claude Desktop 1.1.5368 or later), a supervised first run prevents most of these stalls. After creating the task, she clicks **Run now**, watches for permission prompts and selects "always allow" for each one. Future runs skip most of those prompts. She can review and revoke the approvals later from the **Always allowed** panel on the task's detail page.

File edits are an exception. Selecting "always allow" on a file edit in the task's folder moves only that one session to **Accept edits**, so the change doesn't carry to later runs. Because her cleanup rewrites files, Rosalind sets the task's own permission mode to **Accept edits** in its **Edit** form.